**400 error after a model upgrade. The last message in my conversation is a half-written assistant reply. Related?**

Yes, that final message is the cause. A partial assistant message that you supply for Claude to continue from is called a prefilled response, or prefill. The Claude API no longer supports prefill on the last assistant turn, starting with the Claude 4.6 models and Claude Mythos Preview. Send such a request to any of these models and it returns a 400 error.

Remove the trailing partial assistant message, then get the same effect another way. Depending on what the prefill did, that might be a direct instruction in the system prompt, clearer wording in the `user` message, structured outputs for a fixed schema, or tool calling.